# Troubleshooting group and custom role reads in the Claude Enterprise Admin API

In Claude Enterprise, groups connect members to custom roles. A group's `role_ids` field lists the IDs of the custom roles attached to it, and the custom role endpoints, such as `GET /v1/organizations/rbac_roles/{rbac_role_id}`, resolve those IDs to names and permissions.

**A role ID taken from a group returns 404.** Groups are shared across the parent organization, but every organization under it keeps its own role catalog. When you fetch a role that belongs to a different organization under the same parent, your key gets 404.

**`role_ids` is `null`.** Role data was temporarily unavailable for that read. A group with no roles returns `[]`. Retry the request before concluding anything about the group's roles.

**Some groups never appear.** Check what kind of key you hold. A single-organization key can carry the group scopes, `read:rbac_groups` and `write:rbac_groups`, but it reaches only the groups available to that organization. Reaching every group takes a key that works across all organizations.

**The list stops after one page.** Group and custom-role lists do not page with `before_id` or `after_id`. They return an opaque cursor in `next_page`. Send that value, unaltered, as the `page` parameter of the following request, and continue until `next_page` is `null`.

**It is unclear where a group came from.** Read its `source_type`. The value `direct` marks a group created in claude.ai, and `scim` marks one provisioned by your identity provider.